A developer inherits a nightly job that sends grouped requests to Claude. She has three items on her list: keep using the same container from one request to the next, control the format of the output, and attach descriptive information about each request. She isn't sure where each one belongs.

All three have their own optional parameter in the `params` object of a Message Batches API request (`POST /v1/messages/batches`). The `container` parameter, of type `MessageCreateParamsContainer` or `null`, is a container identifier for reuse across requests. The `output_config` parameter, of type `OutputConfig`, holds configuration options for the model's output, such as the output format. The `metadata` parameter, of type `Metadata`, is an object describing metadata about the request.

Each one sits beside the required `model`, `messages` and `max_tokens`, and she can set any of them independently per request.